**Q: Okay, I've got my Zoom JWT and the Windows SDK is initialized. How do I actually hand the token over?**

The Windows example in the Zoom plugin for Claude (from Anthropic's knowledge-work-plugins repository) does it in four moves. It calls `CreateAuthService(&g_authService)` to obtain an `IAuthService` pointer. It registers an event listener through `SetEvent`. It checks that the JWT (JSON Web Token), held as a `std::wstring`, is not empty. Finally it puts the token in an `AuthContext` and calls `SDKAuth`:

```cpp
AuthContext authContext;
authContext.jwt_token = jwt_token.c_str();
err = g_authService->SDKAuth(authContext);
```

Each of the three SDK calls is checked against `SDKERR_SUCCESS`, and the function returns false on any other value. After `CreateAuthService`, the example also confirms that the pointer is not null.